Before a mobile analytics add-on goes onto the team's list of tools, an IT administrator at a game publisher wants to know who stands behind it and where colleagues will find it when they browse the Claude marketplace.

The marketplace page for the AppFollow AI Toolkit plugin answers both questions. Its developer tier is Verified. According to the marketplace, Verified plugins come from developers whose identity Anthropic has verified, so the label is a statement about the identity of the developer. The plugin is listed under three categories: Product, APIs and Websites. The administrator can therefore record that AppFollow AI Toolkit, which provides workflows for tracking apps, analyzing user complaints and finding keyword opportunities, carries the Verified tier and appears in those three categories.